Claude Code v2.1.277 is the dividing line for how resumed sessions report cost. Before that version, a session resumed through the Claude Agent SDK or `claude -p` started its totals at zero, so each call's results covered only that call and left out the session's earlier spend. In later behavior, totals saved to the transcript at a normal exit are restored when a call resumes or forks the session, and the latest result's `total_cost_usd` gives the estimated session total.